**`configs` as the alternative to `confirm` for keyboard tools**

`configs` holds per-tool settings on the beta computer toolset class in the Claude Python and TypeScript SDKs. Without any entry there, each tool your driver implements is on. One use of `configs` is turning off `type`, `key`, and `hold_key`. A driver that implements any of those three must either disable them this way or receive a `confirm` callable that approves or refuses calls; with neither, the constructor raises a configuration error. A class overriding `execute` is treated as implementing all three.